# Worked Example: Checking the Work on Maria's Case

In the legal-clinic plugin of Anthropic's claude-for-legal repository, the `/ramp` onboarding skill offers a sample fake client for a housing clinic. Maria received a 3-day notice to quit, is two months behind on rent after losing her job, has had a broken heater since November and has two kids. This example applies three of the skill's verification habits to her practice file.

**The draft.** After the practice intake, the student runs:

```
/draft eviction-answer
```

The result is a first draft, which the exercise expects to be competent but not final. The student reads it to find what is right, what is wrong and what should change before the professor sees it. The governing habit is that each output of the plugin is only a place to begin. Had a draft reached a court or a client with no critical reading by the student, the skill would count that as something having gone wrong.

**The research roadmap.** Next comes:

```
/research-start "habitability defense to eviction in [state]"
```

The roadmap lists statutes, case law areas and search terms, and none of its citations are verified. The student picks one statute and explains how to confirm that it is current and applies. This rehearses the rule that no citation goes into any document until it has been verified, since `/research-start` supplies leads rather than authorities.

**An uncertainty flag.** Suppose one of these outputs carries a marker in the form `[UNCERTAIN: ...]`. The skill teaches two proper responses: research the point, or ask the professor. Deleting the flag and moving on is the response it rules out.